A schema in the tabular-review skill (corporate-legal plugin, Anthropic's claude-for-legal repository) defines each table column with a stable `id`, a human `label`, a `type` and a `prompt`. The `prompt` is the question a reviewer reading the document would ask. Columns of type `classify`, which return one value from a fixed list, also carry an `options` list. A column from the skill's example schema:

```yaml
- id: effective_date
  label: "Effective Date"
  type: date
  prompt: "When did the agreement become effective?"
```